**Q: I'm new to the XO Medtech plugin for Claude. How do I see what outreach I owe people today and get through it?**

That job belongs to the `daily-outreach-todo` skill, one of five skills in the XO Medtech plugin. It works through today's outreach to-do list for an XO Medtech campaign, and it goes one contact at a time.

The skill is meant for moments when you ask what outreach is due, or when you want to work your sequence or your follow-ups. A request such as "What outreach is due today on this campaign?" fits its purpose. If you want an overview of a campaign instead of the day's list, the plugin's `campaign-health-check` skill summarizes progress, overdue items, replies and next steps.